**`custom3p_token_limit_reached` event**

`custom3p_token_limit_reached` is the event a Claude Desktop on 3P device sends to the organization's collector when the per-user token cap, `inferenceMaxTokensPerWindow`, stops Claude on that device. The collector can use it to alert an admin. Two conditions must hold for the device to send it: `otlpEndpoint` has to be set, and `otlpDesktopLogLevel` must not be `off`. The cap itself works only when `inferenceTokenWindowHours` is set too.